**Q: Am I right that Claude can look up records in my Bubble app's live database, and not just the development one?**

Yes. The Bubble MCP is the beta connection between Claude and your Bubble account, and with it you can ask Claude to look up records in either your app's development database or its live database. Bubble's listing in the Claude marketplace names both. The same listing mentions a cleanup job you can hand over too: you can ask Claude to clear out workflows and fields that you no longer use. For example, you might ask it to find a record in the live database, then to remove a field your app has stopped using.